`shell: powershell` is the line added to a Claude Code subagent's hook entry when the hook runs on Windows. There the validation script is written in PowerShell. For the `db-reader` example subagent, whose `PreToolUse` hook blocks commands containing SQL write keywords, a Windows setup replaces the Bash version of the validator with a PowerShell script and puts this key in the hook entry:

```yaml
shell: powershell
```